**Scope of the integration-management skill**

The `integration-management` skill in Anthropic's claude-for-legal repository calls itself "the program management layer for post-closing integration", picking up after outside counsel closes the deal. Its territory is the legal workstream: consents, contract assignments, entity rationalization, IP recordals and obligations under the purchase agreement (PA). For that work it tracks what is done, what is due, what is blocked and what needs a decision. The skill states that business integration, IT systems and HR org design are outside what it manages.